**`additionalContext` with multiple hooks and reminder tags**

`additionalContext`, the Claude Code hook field that passes a string into Claude's context, can be returned by several hooks for one event, and Claude receives every value. Claude Code wraps the string in a system reminder. If the string itself includes an opening or closing system reminder tag, Claude gets that tag in escaped form: `<system-reminder>` arrives as `&lt;system-reminder>`.